Before adding anything to Claude, the operations lead at a small marketing agency writes down what each add-on contains and which address it connects to. A colleague has asked for a tool that sends links to people who comment a keyword on social posts, and the lead needs those details for her notes.

The tool is the Chatamatic plugin for Claude, and its marketplace listing shows two items under "What's included". The first is named Chatamatic, and it connects to `mcp.chatamatic.io`. The second is named `comment-to-dm`, and it is for setting up comment-to-DM and keyword DM campaigns with Chatamatic, DM being short for direct message.

Her entry therefore has two lines: one for the Chatamatic component with the address `mcp.chatamatic.io`, and one for `comment-to-dm`. Both come with the plugin listed at claude.com/marketplace/plugins/chatamatic.